**`Paused at usage limit` in the Desktop Code tab**

`Paused at usage limit` is what the Desktop Code tab displays while a Claude Code dynamic workflow run, a script orchestrating many subagents, waits for your claude.ai usage limit to reset. Keep the app open so the run can continue. During the wait, the run's progress line in the task panel and the `/workflows` header show when the limit resets. Pausing requires v2.1.319 or later in the Code tab, and v2.1.271 or later elsewhere.